**Q: ZDR and HIPAA status for Claude's MCP connector, short version please.**

It is not eligible for either. The MCP connector is the beta feature that lets a Messages API call reach remote Model Context Protocol (MCP) servers without a separate MCP client, and this status applies to `/v1/messages` requests that include `mcp_servers`. Zero data retention (ZDR) arrangements do not cover those requests, and they are not HIPAA eligible. Anthropic retains the data according to its standard data retention policy. That includes what is exchanged with the MCP servers, such as tool definitions and the results of tool executions.